Tracing a family tree means following several branches, each with piles of parish records to read. The developer of a genealogy app found one agent's context filling up, and considered saving a duplicate agent with the same prompt and tools to act as a helper.

A duplicate is unnecessary in Claude Managed Agents (beta). The roster entry `{type: "self"}` lets the coordinator spawn copies of itself. Each copy works in its own thread with a fresh context window, and only its report comes back. In Python:

```python
multiagent = {
    "type": "multiagent_20261001",
    "subagents": {"type": "enabled", "predefined_agents": [{"type": "self"}]},
}
```

Pass this as the top-level `multiagent` field of `client.beta.agents.create()`. A roster allows at most one `self` entry, which can be spawned many times. The copies see none of the coordinator's conversation, so each task has to carry its own paths, constraints and report format.